**Starting a Claude Managed Agents session in one call**

Getting an agent working ordinarily involves creating a session and then sending it a `user.message` event, which is two requests. Claude Managed Agents lets you fold both into a single request by seeding the first message at create time. The session that comes back has its agent loop started and is on its way to the `running` status, provided the seeded list contains at least one event. That list is the `initial_events` argument of `client.beta.sessions.create`, available in Python from `anthropic>=0.118.0` with the `managed-agents-2026-04-01` beta header.